**Decision Guide: Which Superclock Skill Fits the Request?**

The Superclock plugin for Claude includes three skills, each meant for a different kind of request. A skill here is a named part of the plugin whose description states what it covers and when to use it. The three are `superclock-onboarding`, `superclock-alarms` and `superclock-cannot-do`. The questions below match a request to one of them.

**Is the person connecting Superclock for the first time, or asking what it can do?**
That is the case for `superclock-onboarding`. This skill handles setup in two steps: Superclock is connected, and then a check confirms that an iPhone is signed in. For timers, a Mac can be the signed-in device.

**Does the request concern an alarm, a timer or a limit on app time?**
Such requests belong to `superclock-alarms`. It covers setting, changing and removing real alarms on the person's iPhone, starting and stopping timers, and setting limits on time in apps. Seeing changes, undoing them and sending feedback fall under it as well.

**Is the person asking for something outside Superclock's abilities?**
The skill for this is `superclock-cannot-do`, which describes what Superclock cannot do "so an assistant says so instead of pretending." It applies to requests such as reading the person's texts, calendar, Health data or contacts, or picking the apps a limit counts.

App limits appear under two skills, and the distinction is narrow. Setting a limit on time in apps is within `superclock-alarms`. Asking Superclock to choose which apps that limit counts is one of the requests that `superclock-cannot-do` is used for.